**Q: Admin here. Steps to change the feedback setting for a Claude Console org?**

It takes two steps. The setting determines whether members of your Claude Console organization can submit thumbs up / thumbs down feedback to Anthropic.

1. Open the Data retention page at platform.claude.com/settings/privacy and locate Usage data and feedback.
2. Toggle the feedback switch on or off.

Turning the switch on lets members send that feedback, and turning it off stops them from doing so. Managing this setting is something an Admin of the Console account does on behalf of the organization.